A hostname containing accented or non-Latin characters is accepted as a Unicode entry in a Claude Messages API domain filter, although that practice is recommended against. The same entry does not meet the rules of an agent toolset. In Claude Managed Agents, where web domain restrictions are in Beta, the domains given to `web_search` and `web_fetch` through `allowed_domains` or `blocked_domains` must be ASCII.